**Idiolect for Claude: totally free, right?**

Only in part. The Claude marketplace listing for Idiolect names three things that are free: capturing your voice, getting your voice card and scoring text. Full ghostwriting is unlocked by the Pro tier. In practice, you can have Idiolect capture how you write from a few pieces of your own writing, receive the voice card, and score text without paying. The listing's own wording is "Free to capture your voice, get your voice card, and score text; Pro unlocks full ghostwriting."